How a lesson gets grounded in standards depends on whether Learning Commons Knowledge Graph tools like `find_standard_statement` are present in the conversation. Claude is told to check this silently at the start, during Step 0 (Route), and the answer selects the path that Step 2 follows. The connector is optional, since lessons can be built either way. This check is part of Anthropic's `k12-lesson-plan-creation` skill for K-12 teachers.